Code running on Azure Functions, Container Apps or App Service gets the Microsoft Entra token for Claude API Workload Identity Federation from a local platform service. The resource requested is `api://<APP_ID>`, built from the client ID of the app registration representing the Claude API audience, and the API version is `2019-08-01`. This Python function returns the token, reading the header value from `IDENTITY_HEADER` and the URL from `IDENTITY_ENDPOINT`:

```python
import os

import requests

AUDIENCE = "api://<APP_ID>"


def fetch_entra_token() -> str:
    response = requests.get(
        os.environ["IDENTITY_ENDPOINT"],
        headers={"X-IDENTITY-HEADER": os.environ["IDENTITY_HEADER"]},
        params={"api-version": "2019-08-01", "resource": AUDIENCE},
        timeout=5,
    )
    response.raise_for_status()
    return response.json()["access_token"]
```